Terminal text is not always the form you want results from a Claude Code session to take. During an incident, for instance, you might prefer a timeline you can view or share that keeps updating while Claude investigates. Claude Code can turn session output into a private, interactive web page for cases like this, and that published page is called an Artifact.